A cell therapy engineer has picked both the medical problem he wants to solve and the cell he wants to solve it with, and the two keep fitting badly. The Parameter Fixation Strategy skill in Anthropic's bio-research plugin illustrates this trap with its example of an over-constrained project: engineering a T cell to produce GLP-1 (glucagon-like peptide-1) for continuous supply.

Two parameters are fixed in that project, GLP-1 delivery and T cell engineering. The skill says the result is a poor technique-application match, a tool forced onto the wrong problem. Its solution is to unfix one parameter. Fixing delivery and floating the cell type lets better options emerge. Fixing the T cell and floating the payload lets better applications emerge. The engineer would decide which of his two commitments matters more and release the other.